Halfway through a feature, a backend engineer at a logistics company realizes that what he needs is scattered: the requirements are in a project tracker and the design notes are in a team knowledge base. He wonders whether his coding assistant can read from those places, and whether it can do anything there besides read.

Claude Code can do both through MCP servers, which connect it to third-party services. It can access two kinds of things that these servers expose: tools and resources. Anthropic's June 18, 2025 announcement of remote MCP support explains that this access lets Claude Code pull context from services such as dev tools, project management systems and knowledge bases, and also take actions within those services. For the engineer, the condition is that each service be reachable through an MCP server.